# Worked Example: Adding Android and iOS Apps to an Existing Bot Campaign

Suppose a company runs a Zoom Virtual Agent bot on its website through a campaign-based embed. It now ships Android and iOS apps and wants the bot to behave consistently there. The apps must be called back when a user exits the bot or is handed off to support, but the bot logic should remain on the web. Nobody wants to rebuild the bot UI natively twice.

Those wishes match all three situations listed for "Virtual Agent Campaign Web and Mobile Wrapper", a use case in the Zoom plugin for Claude in the repository anthropics/knowledge-work-plugins: consistent mobile behavior for an existing web embed, native callbacks for exit or support handoff, and no per-platform rebuild of the bot UI.

Assume the campaign's web behavior has been validated. The team then loads the same campaign URL into a WebView container, a component that shows web content inside a native app, on both Android and iOS. Next it injects bridge handlers, the link between that web content and the app. The flow specifies handlers for exit, common commands and `support_handoff`, so both of the callbacks that the company asked for are on the list.

Two steps are left. The team applies URL governance consistently, covering `_self`, `_blank` and `window.open`. Finally it releases with shared monitoring for engagement start/end metrics.